**What does `resp.ToParam()` do, and when should I call it?**

In the Claude Go SDK it converts a response, which has type `Message`, into a `MessageParam`, the type your conversation history holds. A single call does the whole conversion, so you don't rebuild the content blocks yourself. In a manual tool loop, call it right after checking the request error and before you handle any tool calls in that reply:

```go
if err != nil {
    log.Fatal(err)
}
messages = append(messages, resp.ToParam())
```

With that placement, Claude's reply enters the history ahead of the user message carrying the tool results. It is also already there when the stop reason is `pause_turn` and the loop re-sends the history.